**Q: My understanding is that a Zoom Linux bot authenticates the SDK with a JWT made from its SDK credentials, and that this part doesn't shift between versions. Have I got that right?**

That matches the Meeting SDK Linux guide in the Zoom plugin from Anthropic's knowledge-work-plugins repository. The bot sets `jwt_token` on an `AuthContext` to a JWT generated from the SDK credentials, creates the auth service, and then calls `SDKAuth`:

```cpp
AuthContext auth_ctx;
auth_ctx.jwt_token = getJWTToken();  // Generate from SDK credentials
CreateAuthService(&auth_service);
auth_service->SDKAuth(auth_ctx);
```

The guide marks this JWT step as stable across SDK versions. In its transcription bot pattern, authentication is step two, coming after SDK initialization and before the bot joins the meeting.